**Q: What does a Delaware Inc. owe each year, according to Claude's entity-compliance skill?**

Two things, both due March 1. The entity-compliance skill in Anthropic's corporate-legal plugin says a Delaware corporation (Inc., Corp.) owes an annual report and franchise tax. The annual report captures director and officer information. The franchise tax is calculated by either the authorized-shares method or the assumed-par-value capital method, whichever is lower. As the statutory basis, the skill cites 8 Del. C. §§ 501–502 and tags the citation "[verify current]". Its deadlines reflect publicly available requirements as of the skill's build date, so confirm them with your registered agent or the Secretary of State before relying on them.